**Q: I assumed tau2's command line has flags for the agent's thinking and effort, so a sweep is just a matter of changing arguments. Correct?**

It doesn't have them. According to the tau2-bench reference in the eval-audit-and-sweep skill (Picking the Right Model workshop, anthropics/cwc-workshops), tau2's CLI only exposes `--agent-llm` for the agent model. That flag picks the model but leaves no way to vary extended thinking or effort. The skill therefore patches tau2's code. The file to edit is `src/tau2/agent/llm_agent.py`, where the agent-side completion call lives inside `_generate_next_message`. The patch adds a helper, `_sweep_extra_kwargs()`, that reads two environment variables and merges thinking and effort settings into the call's keyword arguments.